Two requests that nobody on the team remembers writing show up whenever a passenger messages a ferry-timetable bot. One is over quickly, and the other stays open for most of the exchange. The bot uses Claude Managed Agents, with the Anthropic SDK running its custom tools.

Both come from the SDK's session tool runner, the helper that runs custom tools and sends their results to the session. When the application starts it, the runner lists and streams the session's events. OpenTelemetry traces show these requests as `anthropic.sessions.events.list` and `anthropic.sessions.events.stream` spans.

In Anthropic's example trace, the list span runs briefly at the start and the stream span lasts nearly the whole trace, the same pattern that the team sees. To find the agent's actual work, the developers look at the `anthropic.session.turn` spans.